An `anthropic_beta_agent` block holds the definition of one Managed Agents agent in Anthropic's Terraform provider, which is in beta. The block below sets `name`, `model` and `tools`. It selects `claude-opus-5-6`, attaches the `agent_toolset_20260401` toolset and switches off both web tools. Its default permission policy is `auto`, under which a tool call can pause until the client approves or denies it.

```hcl
resource "anthropic_beta_agent" "assistant" {
  name  = "Coding Assistant"
  model = { id = "claude-opus-5-6" }
  tools = [{
    agent_toolset_20260401 = {
      default_config = { permission_policy = { auto = {} } }
      configs = [
        { web_fetch = { enabled = false } },
        { web_search = { enabled = false } },
      ]
    }
  }]
}
```